**Writing a spending cap for a Claude Managed Agents deployment: do I enter dollars as a plain number? I want the same limit the Field monitor quickstart uses.**

Use a quoted string, and count in cents. Field monitor, a template agent that writes a weekly what-changed brief on a technical topic, sets its cap in the deployment YAML like this:

```yaml
budget:
  type: limit
  max_list_cost:
    currency: USD
    amount: "500"
```

Three levels are involved. `budget` has `type: limit` and a `max_list_cost` object, and that object holds the `currency` and the `amount`. Since the amount is in cents, `"500"` is a cap of $5. Reading it as $500 overstates the limit a hundredfold. By the same rule, a $20 cap is written `amount: "2000"`, with the quotes kept.